Amara maintains an open-source catalog of a dozen Claude Code plugins. Her checker output mentions numbered entries and a desktop app, and she can't tell which file to open.

Messages from `claude plugin validate` identify a plugin entry in `marketplace.json` by its index in the plugin list. The index appears in either of two notations, `plugins.1.source` or `plugins[1].source`, and both point to the `source` field of the same entry.

A prefix made of an entry index and `plugin.json →` changes where she should look. A message starting with `plugins[2] plugin.json →` concerns the files of the plugin at index 2, so the fix belongs in that plugin's own files.

The warnings that mention Claude Desktop have a specific meaning as well: they flag names that Claude Desktop rejects.